**Our whole wiki fits under the token limit of the Claude model we use. Any reason to still pick out relevant articles?**

Yes. Fitting inside the context window means there is space for the text, but more context isn't automatically better. As the token count grows, accuracy and recall degrade, an effect called context rot.

A bigger window does let a Claude model handle lengthier, more complex prompts, so the capacity is useful when a task needs it. Deciding what goes into the context matters just as much as how much room there is, though. For a question that three articles answer, selecting those three keeps the token count down.